**Q: Does merging to main automatically ship a new Claude Agent SDK for Python release to PyPI? I took over some maintainer duties and assumed so.**

A release starts with a manual step instead. The Claude Agent SDK for Python package is published to PyPI, the Python Package Index, by the GitHub Actions workflow defined in `.github/workflows/publish.yml` in the anthropics/claude-agent-sdk-python repository. To create a new release, a maintainer opens the repository's Actions tab and triggers that workflow by hand, supplying the package version to publish and the Claude Code CLI version to bundle. The workflow then handles the build and the upload to PyPI.